**Subagent worktree check at finish in Claude Code**

A subagent worktree is the separate git working directory that a Claude Code subagent runs in. Once the subagent finishes, Claude Code inspects it with git. If there are changed files, untracked files or new commits, the worktree stays until it qualifies for the periodic sweep that removes old worktrees. If `git status` is clean and no new commits exist, Claude Code can remove it right away. A worktree created by your `WorktreeCreate` hook is the exception, and the WorktreeRemove documentation covers that case.